**When Cowork acts without ever stopping to ask**

A Claude Cowork session in which Claude doesn't pause at all, including for unsafe actions, and in which connector tools marked **Needs approval** run with no prompt, is using the least restrictive of the three approval modes. That behavior can put your data at risk, so read Anthropic's guidance on using Cowork safely before choosing it. The picker label is **Skip**, the full menu name is **Skip all approvals**, and Team and Enterprise members get it only once an admin has allowed it.